A podcast-notes app has been generating episode summaries in Java for months. A teammate adds `.beta()` to the call in order to try a newer capability, and suddenly the variables holding the reply no longer type-check.

The Anthropic Java SDK has two paths for messages, and each has its own package of types. `client.messages()` is the non-beta path and works with `com.anthropic.models.messages.*`. `client.beta().messages()` is the beta path and works with `com.anthropic.models.beta.messages.*`.

Switching paths therefore means switching imports. The app's code used `Message` and `StopReason` from the non-beta package; on the beta path the types are `BetaMessage` and `BetaStopReason`.

```java
import com.anthropic.models.beta.messages.BetaMessage;
import com.anthropic.models.beta.messages.BetaStopReason;
```

The feature determines the path. Context editing and the MCP connector are on the beta endpoint, while the memory tool and programmatic tool calling are non-beta.